The last steps of the job-post-builder skill's DocuSign flow, in Anthropic's Small Business plugin, cover signature fields and the handover. Claude places a Signature field and a Date Signed field on the candidate acceptance line at the bottom of the offer letter. It saves the envelope as a draft and does not send it. Claude then gives the user the draft link, asking them to review the signature placement and to confirm in the conversation when they are ready to send.